A community organizer helping families follow their court cases wonders whether people would actually use a chat tool for legal documents, or find it strange. Adalat AI, a legal-tech nonprofit, launched a Claude-powered national court case helpline on WhatsApp in India, and its co-founder and CEO Utkarsh Saxena reported that early user feedback was strong. He said users were "very surprised that this is accessible on WhatsApp." By his account, the combination mattered: people chat on WhatsApp, receive the actual court document, and then get it translated and summarized. Saxena said that idea "has been transformative." On the helpline, anyone in India can search for a case, check its status, see the next hearing date, and download orders, while Claude summarizes the orders and translates them into the user's chosen language.